**Three grader events: `_start`, `_ongoing`, `_end`**

The prefix `span.outcome_evaluation` names a family of three Claude Managed Agents events: `span.outcome_evaluation_start`, `span.outcome_evaluation_ongoing` and `span.outcome_evaluation_end`. They report the progress of the grader in outcome-oriented sessions, meaning sessions where a `user.define_outcome` event started a rubric-graded iterate loop. They share the `span.*` namespace with `span.model_request_start` and `span.model_request_end`, which mark model inference rather than grading.